**If nobody may hard-delete under `slab/`, won't old versions pile up forever in our EFS bucket?**

They won't, because lifecycle rules do the removing. In a customer-held S3 bucket for Enterprise Frontier Safeguards (EFS) on Claude Platform, `slab/` and `safeguards-data/slab/` hold retained data, and noncurrent versions in both folders expire after 3 days.

What the bucket policy blocks is requests. The statement `NobodyHardDeletesSlabVersions` denies `s3:DeleteObjectVersion` on those two folders to principal `*`, which covers Anthropic's roles and yours alike. While it stands, no request can permanently delete a version there, yet lifecycle expiry keeps working. The practical consequence comes at teardown: to empty the bucket, you have to remove that statement first.